**Subagent prompt cache TTL in Claude Code**

Subagents in Claude Code get a five-minute prompt cache TTL (time to live) by default, even on a Claude subscription. They fall outside the main-conversation TTL bucket, the group of requests that receives one hour on a subscription within plan usage. The five minutes apply until you choose a longer TTL, for example with the `subagentPromptCacheTtl` setting or this environment variable, both of which require Claude Code v2.1.242 or later:

```bash
export CLAUDE_CODE_SUBAGENT_PROMPT_CACHE_TTL=1h
```